**`prependPlugins` and policy mods in Claude Code**

`prependPlugins` is the list in which an organization names certain Claude Code mods. A mod is plugin code whose hooks handle Claude Code events such as `tool.call`. Any mod that appears in `prependPlugins` can act as a policy mod: it is able to refuse another mod, and the refusal takes effect before that other mod loads. The example policy mod `acme-guard`, for instance, stops a mod whose code calls `$.process.run` and lets through a mod that starts no process.